**`.claude/skills/` at the repository root**

`.claude/skills/` at the root of a mounted GitHub repository is the single place where Claude Managed Agents (beta `managed-agents-2026-04-01`) looks for repository skills. Each skill gets its own directory inside it, and each of those directories has a `SKILL.md` at its top level. Claude Code uses the same convention. Discovery works on Anthropic-hosted `anthropic_cloud` environments only.

```
your-repo/
└── .claude/
    └── skills/
        ├── cookbook-audit/
        │   └── SKILL.md
        └── another-skill/
            └── SKILL.md
```